A university librarian wants colleagues and faculty, and not only undergraduates, to take part in discussions about AI. She asks whether a student backed by Anthropic would ever reach people like her.

One ambassador's account suggests it can happen. Charles Zuo of NYU, a participant in Anthropic's Claude Campus Ambassadors program for student-led AI initiatives, said: "Being a Claude Campus Ambassador gave me the opportunity to spark meaningful conversations about AI, not just with students, but also with researchers, professors, and staff across campus." Zuo added that it was exciting to help more people explore how Claude can support their work, "while also advancing awareness around safe, responsible AI." The librarian belongs to the staff audience Zuo named, although the statement describes Zuo's own experience at NYU.